**Troubleshooting: a sandboxed command in Claude Code can't write to a path you allowed**

*Symptom:* Claude Code's sandbox is on, you granted write access through `sandbox.filesystem.allowWrite` or an `Edit(...)` allow rule, and a sandboxed command still can't write there. Check these causes in turn.

**The entry has an unsupported wildcard (Linux and WSL2).** For `allowWrite`, `denyWrite`, and `ask` entries for writes, nothing but a trailing `/**` acts as a wildcard. With `./src/*`, you have allowed only something in `src` that is itself named `*`. Change it to `./src`, which covers everything below, or add one entry per path.

**An `Edit` permission rule has such a wildcard (Linux and WSL2).** Run `/sandbox` in a session and open the **Config** tab. It warns about `Edit` rules containing any wildcard other than a trailing `/**`, because those wildcards don't work for sandboxed commands. Put each path the rule should cover, or the directory holding them, in `allowWrite` for an allow rule or in `denyWrite` for a deny rule.

**The path doesn't exist yet (Linux and WSL2).** An `allowWrite` entry for a missing path has no effect. Create the path first.

**The file is at a protected path.** To change a file at a path that the sandbox protects, edit it yourself.

**A stricter setting overrides the repository.** Claude Code normally merges `allowWrite` entries from the settings files the session loads and adds paths from `Edit(...)` allow rules that apply to the sandbox. It can ignore a repository's entries when `permissions.blockReadsOutsideWorkingDirectories` covers sandboxed commands, in which case the repository's `Edit(...)` rule paths are ignored too. Certain keys or a read deny, such as a `denyRead` entry, in managed settings or `--settings` can have the same effect on the repository's entries.